Meeting Summaries and meeting next steps are two features of Zoom AI Companion, Zoom's AI assistant. In both, Anthropic's Claude helps generate automated recaps of a meeting along with next steps. Anthropic's case study on Zoom says the purpose is to let participants stay fully engaged during a meeting without worrying about note-taking, so they can focus on strategic discussion instead of documentation.